After two hours of refining her Agent Skill in one long conversation, Elena tested it in that same conversation and it performed well. A coworker who tried it cold got weaker results, and Elena suspects the agent had been drawing on things she said earlier.

Each run in Agent Skills evals (structured tests of a skill's output) should start with a clean context, carrying no leftover state from previous runs or from the skill development process. That way the agent follows only what `SKILL.md` tells it.

How Elena gets this isolation depends on her environment. Where subagents are supported, as in Claude Code, it comes naturally because each child task starts fresh, so she can hand each run to a subagent. Without subagents, she should open a separate session for each run.